The refund window, the tone requirement, and the quality bar all survived one automated review of a support-desk prompt, and the tool named them as deliberately untouched. Its suggested changes arrived as a diff following the findings, which left the developer with a patch to inspect instead of a rewritten prompt. That is how `/claude-api prompt-audit` behaves, the Claude Code command that looks for text written for a different Claude model.